# Briefing: how the hiring-screener skill learns from a new hire

**Subject.** The hiring-screener skill in Anthropic's Small Business plugin uses a hire's first month both to check on the hire and to improve two things the business keeps: its hiring rubric (the criteria against which the person was hired) and its written standard operating procedures, or SOPs.

**What the hire receives.** The learning group of the skill's onboarding checklist supplies the SOPs relevant to the role. They come from what the business already has written down and are put in reading order. The group also includes safety and compliance training, with its deadline, and a first-week goal in concrete terms.

**When progress is checked.** Three checkpoints are on the calendar before day one. At the end of week 1 the check is whether the hire has what they need and what is unclear, while fixes are still cheap. Day 14 covers how the work is going from both sides, with the first real feedback in both directions. Day 30 is an honest read on fit.

**How day 30 works.** The hire is measured against the rubric that got them hired: the same criteria, now with evidence from actual work. The skill's onboarding reference calls this the moment to address a mismatch, and says most small and medium businesses skip it and regret that at month six.

**What comes back to the business.** Once the hire is settled, the skill recommends two follow-ups. The first is noting which rubric criteria actually predicted performance and which turned out not to matter, so the next hire's rubric is better. The second is collecting the hire's first-weeks questions into a running list for the owner, because each question marks a gap in the knowledge base. In the reference's words, "a new hire is the best SOP auditor the company will ever have, and only for about a month."